# A conversation about a sales export and the Claude API

**Priya:** My plan is to paste the sales CSV into the prompt and ask Claude for totals by region.

**Marco:** Totals, filtered counts, group-bys and date filters are computation. Upload the file with the Files API and have Claude query it with code execution.

**Priya:** Is pasting really so heavy?

**Marco:** Anthropic tried it with a public CSV of 1,862 rows. In the prompt, that table weighed about 91,000 input tokens, and every request carried it.

**Priya:** Expensive, then. Were the answers at least right?

**Marco:** Mostly not. They asked 25 aggregate questions and computed the reference answers with pandas. Claude Sonnet 5 got 7 correct from the pasted table, at $5.01. With the upload and code execution it got all 25 for $0.40, roughly a twelfth of the cost. Claude Opus 5 followed the same pattern. Neither setup used prompt caching.

**Priya:** The assistant also calls several internal lookup tools per question. Is there a comparable trick?

**Marco:** Programmatic tool calling. Claude runs the calls from code, and the context receives only the filtered result. The figure reported for agentic search benchmarks is 24% fewer input tokens, and the score went up.

**Priya:** So I switch on every trimming feature and ship?

**Marco:** Measure first. Cutting tokens that have no influence on the answer seldom costs quality, but some of these levers failed to save money in Anthropic's tests. They also interact with each other and with the prompt cache. Look at the net effect of each change, and check cache diagnostics to see that your cached prefix is still intact afterward.